Tyler Phillips, AI Product Lead at the sales engagement company Apollo, named three things that large language models (LLMs) made possible for his company. In Anthropic's customer story about Apollo, he said: "When LLMs came on the scene, it unlocked three things for us: Improving the underlying data layer for better lead discovery, enabling smarter prospect research, and fundamentally enhancing the quality of sales messaging." Apollo went on to use Claude for its AI messaging.